**TCP 443 and the MCP tunnel firewall rules**

TCP 443 is the port on which a Claude Enterprise MCP tunnel deployment makes outbound connections to the required hostnames, so the firewall has to permit them, together with DNS. A separate requirement applies to organizations that have an IP allowlist. There, an Owner adds the egress address of the deployment, or the egress address of its forward proxy.